Application logs for a recurring agent often hold IDs of both the schedule and its individual firings, and Claude Managed Agents (beta) makes them distinguishable by their first characters. If the ID refers to one attempt to trigger the agent, scheduled or manual, it names a deployment run record and begins with `drun_`. If it refers to the thing that holds the cron schedule, it names a scheduled deployment and begins with `depl_`. The first kind fits `/v1/deployment_runs/{deployment_run_id}`, and the second fits `/v1/deployments/{deployment_id}`.